The value `deny`, when it appears in `evaluated_permission` on a custom tool call in Claude Managed Agents (beta), means that the application skips the call and executes nothing. The agent still learns what happened, because it receives a tool result saying the call was denied. Sending a `user.tool_confirmation` cannot reverse the outcome: the API rejects a confirmation for any call not evaluated as `ask` with a 400 error.